**Synchronous code next to the Managed Agents session tool runner**

A slow synchronous rule check in `approve()`, or a blocking call in the body of an async tool, is not allowed to run directly when the Claude Managed Agents session tool runner and the developer's event loop work side by side under `asyncio`. Neither the approval function nor an async tool may block. In Python the blocking part is handed to a thread and awaited:

```python
allowed = await asyncio.to_thread(approve, event)  # approve() is your own blocking function
result = "allow" if allowed else "deny"
```

The standard-library call for that hand-off is `asyncio.to_thread`.